`name` is the only required top-level key in a Claude Code plugin manifest, the file saved at `.claude-plugin/plugin.json`. It identifies the plugin, should be written in kebab-case, and serves as the namespace for every component the plugin ships. An agent called `reviewer` in the plugin below appears as `deploy-tools:reviewer`. The optional `displayName` string changes the label shown in the UI.

```json
{
  "name": "deploy-tools",
  "displayName": "Deploy Tools"
}
```